Film producers paste a detailed brief into a script-breakdown tool, and `claude-opus-5-5` then looks up props and locations scene by scene. Since the brief rides along on every call, the developer multiplied its length by the expected number of calls when sizing the token allowance.

No multiplication is needed with a task budget, the advisory token countdown that Claude receives for an agentic turn (all work done in response to one user message without tool results). Messages resent within the turn are charged once. In Anthropic's worked example, the client sent the user message three times and the first assistant message twice, each was counted a single time, and the turn spent 19,000 of 100,000 tokens.

Task budgets are in beta on the Claude API: add `task_budget` to `output_config` and send the header `task-budgets-2026-03-13`. While the client keeps resending the full history, omit the `remaining` field.